# Briefing: What Three Services Firms Forecast for AI Agents in 2026

Chapter 06 of Anthropic's 2026 State of AI Agents report, titled "Outlooks and perspectives", gathered forecasts from leading services providers. Accenture, Boston Consulting Group (BCG) and Deloitte each contributed, and the chapter said these providers see 2026 as marking AI agents' transition from pilots to production systems.

**Accenture.** The firm forecast that in 2026 AI agents will become essential enterprise tools, handling complex workflows and team collaboration at scale. It named conversational interfaces as the key enabler, meaning interfaces that let users work with AI through natural dialogue rather than rigid commands.

**BCG.** BCG expected 2026 to mark the shift to agents driving measurable business impact beyond coding. It traced early successes to constrained agents, which are systems designed for specific, bounded tasks. Autonomous agents, in BCG's view, promise more scalability and flexibility and can change how companies operate if they are built well.

**Deloitte.** Deloitte predicted that organizations will pivot from exploring agentic AI to scaling it in 2026 by redesigning workflows and entire business units. It cautioned that technical deployment is only half the challenge. The deeper risk it identified is failing to sustain behavior change once workflows have been transformed.

**Usage evidence.** Alongside these forecasts, the chapter cited Anthropic's 2025 Economic Index, an analysis of over 3.5 million anonymized Claude conversations meant to show how AI is used across industries. The Index found enterprises moving beyond experimentation toward systematic deployment. Usage was concentrated in areas where AI capabilities are strongest and organizational barriers are lowest.